**Q: Does any Claude model change its rates when the prompt gets very long?**

One model in Anthropic's pricing table does: Claude Haiku 5.5. It has one set of rates for prompts up to 100,000 tokens and another, five times higher, for prompts over 100,000 tokens. In USD per MTok (million tokens):

| Category | Up to 100,000 tokens | Over 100,000 tokens |
| :--- | :--- | :--- |
| Base input | $0.10 | $0.50 |
| 5-minute cache writes | $0.125 | $0.625 |
| 1-hour cache writes | $0.20 | $1 |
| Cache hits and refreshes | $0.01 | $0.05 |
| Output | $0.50 | $2.50 |

The prompt's size decides the tier, yet the output rate and the three prompt cache rates rise along with the input rate. Every other model in the table is listed with a single set of rates.